Updating a Claude organization's permitted IP ranges from internal tooling is possible through the Admin API, while setup in settings is done by an organization admin or owner (an owner or primary owner in Claude Enterprise). Whichever route is used, the ranges apply organization-wide, and a covered request whose public IP address falls outside them is denied. This organization-wide set of ranges is the IP allowlist, currently a beta feature.